Suppose an application runs on Claude Haiku 5.5 and a request is declined with `stop_reason: "refusal"`. Claude Haiku 5.5 has no server-side fallback, so passing the request to another model is up to the developer. The same holds on the Claude API when a developer wants custom logic around how the retry happens. Both cases call for writing the retry yourself: detect the refusal in application code and send the request to a second model.